**Q: I added an MCP server to Claude Code, switched to a different directory, and now it's gone. I thought `claude mcp add` registered servers for my whole machine?**

It doesn't by default. `claude mcp add` saves the server to local config for the project folder you ran it in, and Claude Code only sees that server when it runs from the same folder. Suppose you ran this inside `mcp-quickstart`:

```bash
claude mcp add --transport http quickstart http://localhost:3000/mcp
```

The confirmation ends in `to local config`, and the `quickstart` entry belongs to `mcp-quickstart`. Change back into that folder before running `claude mcp list`, `claude -p` or an interactive `claude` session that needs the server.